A recipe-clipping app reports a tab titled `Grandma's "Best" Pie`, and the title reaches Claude cluttered with extra backslashes. The developer had added escaping to the title text as a precaution before building the tab report.

That step duplicates the API's work. In the browser use tool (`browser_toolset_20260801`), tabs are reported in a `browser_state` block, and the API escapes double quotes and backslashes in titles when rendering them for Claude. A pre-escaped title arrives double-escaped, so remove the extra escaping. Titles still come from the page, and truncating or dropping suspicious ones remains worthwhile.

Downloads follow the same pattern. When the app reports a downloaded recipe file in the block's `state_changes` field, that entry's `url`, `path`, and `error` render into text Claude reads. The API quotes and escapes them as it does titles, and your executor should treat all three as untrusted.